**Can the API narrow my list of memory stores by date, or do I fetch them all and filter client-side?**

The API can do it. ListMemoryStores (`GET /v1/memory_stores`) in Claude Managed Agents filters on creation time with two parameters: `created_at_gte` sets the lower bound and `created_at_lte` sets the upper bound. A third parameter, `include_archived`, controls whether archived stores appear in the results.

```
GET /v1/memory_stores?created_at_gte=<start>&created_at_lte=<end>
anthropic-beta: agent-memory-2026-07-22
```

Think about `include_archived` when the list feeds a picker for new sessions. An archived store is still readable through the API, but it can't be written to or attached to a new session. The endpoint is in beta, which is why the request carries the `anthropic-beta` header shown above.